The `timeout` field in a Claude Code hook definition sets that hook's own time limit. According to the plugin-dev hook-development skill, a hook without the field gets a default that depends on its type: 60 seconds for command hooks, which execute bash commands, and 30 seconds for prompt hooks, which use LLM-driven decision making. This command hook sets its limit to 10:

```json
{
  "type": "command",
  "command": "bash script.sh",
  "timeout": 10
}
```